**Q: New to AWS here. I keep seeing "US, EU, JP, AU" next to regions for Claude on Bedrock. What do those labels mean?**

They are the geographies of Amazon Bedrock's inference profiles. With Claude in Amazon Bedrock (the Messages API on the `bedrock-mantle` endpoint), an inference profile routes requests across multiple regions within one geography, and four are offered: US, EU, JP, and AU.

A profile sits between the other routing choices. The global endpoint routes across all available regions, and a regional endpoint resolves to one region that you name. For example, `ap-northeast-1` (Tokyo) and `ap-northeast-3` (Osaka) both list JP, while `ap-southeast-2` (Sydney) and `ap-southeast-4` (Melbourne) both list AU.